**I've always assumed server-side tools like the code sandbox only work on regular, one-at-a-time calls. For a few thousand offline statistics questions, do I need a loop of normal requests?**

No loop is required for that reason. Claude's code execution tool, which runs Bash commands and file operations in Anthropic's sandboxed container, can be included in requests sent through the Messages Batches API.

Batching doesn't change what the tool calls cost: code execution calls in a batch are priced the same as those in regular Messages API requests. So they are free beyond token costs when `web_search_20260209` or `web_fetch_20260209` (or later) is in the request. Otherwise execution time is billed, with a 5-minute minimum, 1,550 free hours per organization each month, and $0.05 USD per hour, per container, after that.